Administrators who manage Macs with Jamf or Iru (Kandji) can push Claude Code managed settings through a **Custom Settings** payload, using `com.anthropic.claudecode` as the preference domain. The anthropics/claude-code GitHub repository supplies a starting file for that payload among its community-maintained MDM (mobile device management) examples, which carry a warning that they may be incorrect or unsupported. Inside `examples/mdm`, the template for this route is:

```
macos/com.anthropic.claudecode.plist
```